A school district's timetable lives in an old program with no export button, so a developer built an automation in which Claude Haiku 4.5 looks at the screen and works the mouse and keyboard to copy class lists out. One copy runs on the Claude API, and a second runs on Amazon Bedrock. Both are due to move to Claude Haiku 5.5.

The feature involved is computer use, and the automation declares it as `computer_20250124`. For Claude Haiku 5.5, that version is replaced with the `computer_toolset_20260801` toolset. The Claude API copy should make that swap along with changing its model ID to `claude-haiku-5-5`.

The Amazon Bedrock copy has a second choice: `computer_20251124` also works there with Claude Haiku 5.5. That alternative is stated for Amazon Bedrock only. Neither copy should keep `computer_20250124`.